**Q: Do I really have to type out every test case myself to evaluate a Claude API prompt? That sounds like a long afternoon.**

You don't have to. An evaluation dataset, meaning the inputs that you feed into a prompt to see how it performs, can be created in either of two ways: you write it by hand, or you have Claude generate it automatically.

Claude Academy's "Building with the Claude API" course takes the automatic route. It defines a Python function called `generate_dataset()` that asks Claude for an array of JSON objects, each with a `"task"` property describing an AWS-related job that needs Python, JSON or a regex. Writing such an array of task objects by hand is the other option.